**Questions developers ask about waiting on async tools (Claude Messages API)**

Async tools let an application answer a slow tool call with a `tool_result` that has `status: "running"` and deliver the outcome afterward in another `tool_result` for the same call, known as a late result.

*My loop exits when `stop_reason` is `end_turn`. Is that still right?*
Only when no call is running. Claude can end its turn while a call runs, and a loop that exits there never delivers that call's result. Continue until every async call has ended.

*How long should I wait?*
The API measures no timeout, so the limit is yours to set. Choose a value longer than your slowest tool takes. Once it passes, end the running calls with a `failed` result, and stop the work in your own code, because that result only informs Claude.

*Can I forward each log line as it appears?*
A late result can have `status: "running"` and carry partial output, but every such update costs one request and one response from Claude. Gather whatever arrives between requests and send a single block.

*A response came back with no blocks in `content`. What do I store?*
Nothing. The response that ends Claude's turn can be empty. If your loop appends every response to `messages`, add a check that skips this one.

*A result and a user message are both ready, and I use Claude Haiku 5.5. Do they go together?*
Send them separately on this model. Put the result in a request of its own, let Claude respond, and send the user's text afterward. Claude Haiku 5.5 disregards a late result more often when user text shares its message. On other models, both go in one message with the result first.